The Otter.ai listing in the Claude marketplace names two uses for Otter's MCP Server, the server that integrates with Otter.ai's meeting intelligence platform. According to the listing, it helps teams review past discussions and helps them prepare for meetings. The listing says that teams can do both "without leaving Claude".